**Claude Haiku 5.5 thinks adaptively**

Under adaptive thinking, Claude Haiku 5.5 chooses for itself how much to think about a request. Developers influence that choice through the effort parameter, whose default for this model on the Claude API is `medium`. Adaptive thinking is distinct from extended thinking, the manual mode configured with `budget_tokens`, which is a feature of earlier Claude models.